**I'm new to the Anthropic Python SDK. I called `client.messages.create` and got back an object whose `content` is a list. How do I turn that into a plain string?**

Filter the list for text blocks and join them. The Claude Cookbook recipe "Using Haiku as a sub-agent" (March 13, 2024) reads Claude API responses with this expression:

```python
"".join(block.text for block in response.content if block.type == "text")
```

Every item in `response.content` has a `type`. The condition keeps only blocks whose type is `"text"`, and `join` concatenates their `text` values into one string. The recipe uses the expression both for the prompt written by Claude Opus 5.5 and for the extractions returned by Claude Haiku 5.5.